MLflow Skills is a plugin listed in the Claude marketplace. It supplies skills for tracing, evaluating and improving AI agents with MLflow, an open-source observability and evaluation platform. According to its marketplace listing, the plugin supports the full agent improvement loop, which runs through five stages in order: instrument → trace → evaluate → iterate → validate. It is used from Claude Code and requires MLflow 3.8+.